**`print_activity()` and `get_activity_text()` in the Claude Cookbook research module**

These two functions belong to the interface of `research_agent/agent.py`, the Claude Cookbook module that packages a research agent built with the Claude Agent SDK for Python. `print_activity()` shows what the agent is doing in real time, and the module imports it from shared utilities. It is called on each message as the message arrives, for example from a `ClaudeSDKClient` named `research_agent`:

```python
from utils.agent_visualizer import print_activity

async for msg in research_agent.receive_response():
    print_activity(msg)
```

`get_activity_text()` extracts the activity text so that custom handlers, such as logging or monitoring, can use it.